*Akzo Nobel Chemicals v. Commission* (C-550/07 P) is cited in the privilege-log-review skill of Anthropic's litigation-legal plugin (claude-for-legal repository) as the authority on in-house counsel in EU competition (DG COMP) proceedings. The skill states that under this case, communications with in-house counsel are not privileged in those proceedings, because the CJEU held that privilege applies only to communications with independent external lawyers. It adds that in-house counsel documents are compellable if the matter involves EU competition or state aid.